**A setup script that looks before it creates**

Two enabled organization webhook endpoints (beta, Claude API) in one organization can't share a URL, so a setup script should see what exists first. This Python SDK script reads an Admin API key from `ANTHROPIC_API_KEY` and registers for encryption key events only if the URL is unused.

```python
import anthropic

client = anthropic.Anthropic()
URL = "https://example.com/anthropic-webhooks"

known = [e.url for e in client.beta.organization.webhooks.list()]

if URL not in known:
    endpoint = client.beta.organization.webhooks.create(
        url=URL,
        name="Key alerts",
        enabled_events=["external_key.failed", "external_key.recovered"],
    )
    print(endpoint.id)
```

No header appears in the code. Endpoint management requires `anthropic-beta: webhooks-2026-10-07`, and both the SDK and the CLI attach it automatically.

The `list()` call corresponds to `GET /v1/organizations/webhooks`. On a first run with no endpoints, the API answers `{"data": [], "has_more": false}`. A list response holds 20 endpoints at most by default, and `limit` allows up to 100. If a response has `has_more` equal to `true`, its `last_id` becomes the `after_id` of the next request.

The `create()` call corresponds to `POST /v1/organizations/webhooks`. Its response carries the new endpoint's fields together with `signing_secret`, which the receiver uses to verify deliveries. Store the secret securely at this point, since only create and replace-secret responses include it.

Keep the printed `id` too. Later requests go to `/v1/organizations/webhooks/{webhook_endpoint_id}`, where `GET` reads the endpoint, `DELETE` removes it, and `POST` updates its `url`, `name`, `description`, `enabled_events`, or `state`.